Anthropic's Claude campus program is divided into three tracks by level of study. Undergraduates apply to lead a Claude Builder Club. Master's students in STEM or the humanities apply to lead Claude Campus Conversations. PhD students and postdoctoral researchers apply to lead Claude Science workshops for fellow researchers. Each track puts the student in a leading role on their own campus.